Claude Consumption Units (CCUs) are the unit in which Claude in Microsoft Foundry counts usage for billing. Consumption is metered every hour, and the accumulated charges are invoiced once a month in arrears, meaning after the usage has taken place. The billing channel is the Azure Marketplace, so the charges for Claude appear on the customer's Azure bill.